# The Retirement of Dispatch in Claude Cowork

Dispatch was a limited beta feature of Claude Cowork. A person could send Claude a message from a phone, and Claude would carry out the work on that person's computer. The feature has been retired.

When Dispatch turns off, several things end together. It no longer accepts messages, a new phone can't be paired, and Dispatch notifications stop. The feature disappears from Claude Desktop and from the web. Claude Mobile treats it differently: if the user has chat history, the Dispatch tab remains but becomes read-only. Past chats can be read there only for now, so anything worth keeping should be saved.

Users have a window in which to take their data with them. For at least 30 days after the retirement notice appeared in Dispatch, a user can copy Dispatch data to a project, download it, or do both. The user's plan and the organization's restrictions determine which of these are open. The two options, labeled "Copy to project" and "Download files," preserve an identical set of three items:

1. the Dispatch memory
2. the chat history
3. a list of scheduled tasks

Nothing is transferred automatically. Memory and chats stay where they are until the user chooses to move them, and using either option leaves the data in Dispatch unchanged and undeleted.

One feature that could be confused with Dispatch is outside the scope of this change. Remote Control for Claude Code isn't affected by the Dispatch retirement.